**backend-verify.cjs in riv2025-long-horizon-coding-agent-demo**

`frontend-scaffold-template/backend-verify.cjs` is a script created for the issue #22 backend test verification fix in Anthropic's archived riv2025-long-horizon-coding-agent-demo project, in commits on `kb/improved-harness`. It runs shell commands and produces two artifacts, a `-result.txt` file and a `-console.txt` file. Alongside it, `src/security.py` gained an alternative verification path. That path does not require screenshots and accepts a `-result.txt` file containing this sentinel:

```
VERIFIED_BY: backend-verify.cjs
```